Felix built guards that watch Claude Code's file searches by inspecting `Bash` commands. Since his team enabled Code Mode, the experimental feature in which Claude writes JavaScript that makes tool calls, searches happen that his guards never see.

The reason is that Code Mode code can, by default, search with the `Grep` and `Glob` tools without running any `Bash` command. Felix adds the same kind of check for those two tools. With a hook, he uses the matcher `Grep|Glob` and reads the tools' input, such as `pattern` and the optional `path`. With permission rules, he can require approval:

```json
{
  "permissions": {
    "ask": ["Grep", "Glob"]
  }
}
```

Putting `Grep` and `Glob` in his `deny` rules instead would remove both tools altogether.